With a single GPU available for a binder design campaign, the waiting time during a GPU step can be filled with tasks that need only the CPU. Earlier results can be read, the checks from the `binder-gauntlet` skill can be run, and the report can be written, while GPU steps themselves go one after another and never together. This advice appears under the heading "Parallelism" in the step catalogue of Binder Gauntlet, the de novo miniprotein binder guide kept in the anthropics/life-sciences GitHub repository.